**Deciding whether a member finished a Claude Academy course**

When counting course completions, count only records that carry the completed status, `BetaAcademyEnrollmentCompletedStatus`. A member who has started a lesson shows `in_progress`, one who has enrolled shows `enrolled`, and one who has withdrawn shows `withdrawn`. Any `type` that your code does not know belongs in the not-completed group. This information lives in the `status` field of each `BetaAcademyEnrollment` from List Academy Enrollments (`GET /v1/organizations/academy/enrollments`), a beta Claude API endpoint. It is open to Claude Enterprise organizations and closed to Claude Platform (Claude Console) organizations and any with HIPAA readiness enabled.

```json
"status": {
  "type": "in_progress"
}
```